Repeated reversals of automated settings have a specific remedy in Claude Tag. Say a Terraform configuration selects Claude's model through the Claude Tag API, a beta open only to Claude Enterprise organizations, and colleagues keep choosing a different one by hand. An organization setting exists that causes claude.ai and Slack to turn down most such edits, although certain exceptions still go through. That setting is Claude Tag read-only mode.